**Q: Small files download so fast in our browser tool that they start and finish within one call. Should the `browser_state` block for the Claude API list both a started and a completed event?**

List only the completed one. On the beta Messages endpoint, the `state_changes` array of a `browser_state` block allows at most one state change per `download_id` in each result, so a started and completed pair for the same file can't share a result.

There are two valid patterns. When a download spans several calls, it is first reported as `download_started`, and the result of the call in which it finishes reports the completion under the same `download_id`. When a download finishes during the very call that started it, the completion is reported without any prior `download_started`.